"Take steps off the model" names a simple latency rule for Claude API agent loops: work that needs no model gets no model call. Typical candidates are a format conversion, a lookup by key, and arithmetic that the application can perform. Ordinary code handles these steps, the loop makes fewer calls, and each call removed also removes its time to first token, the wait before the model starts to respond.